**I've been in senior support for years, and engineers keep bouncing my handoffs back for missing details. What does Anthropic's customer-escalation skill say an engineering escalation needs?**

In the customer-escalation skill, part of Anthropic's customer-support plugin, this path is called L2 → Engineering. It runs from senior support (L2) to the engineering team for the relevant product area. It fits four situations: a confirmed bug, an infrastructure issue, a needed code change, or a problem requiring system-level investigation. The skill lists five things to include: full reproduction steps, environment details, logs or error messages, business impact, and the customer timeline.